The Write tool is how the agent in the email-agent demo (anthropics/claude-agent-sdk-demos) creates a listener, a script that runs when an email event occurs. In the Listeners specification, the user makes a natural-language request such as "Let me know immediately when boss sends urgent emails", and the agent writes a TypeScript file in `agent/custom_scripts/listeners/`, for example `boss-urgent.ts`. The file exports `config` and `handler`:

```typescript
export const config: ListenerConfig = {
  id: "boss_urgent",
  name: "Boss Urgent Watcher",
  enabled: true,
  event: "email_received"
};

export async function handler(email: Email, context: ListenerContext): Promise<void> {
  // filtering and context calls
}
```